**Q: Ugh, our people sign in to the company gateway with a device code and get asked to do it again whenever the token runs out. Is that just how Claude Desktop works on a third-party deployment?**

It doesn't have to be. On third-party (3P) deployments, Claude Desktop v1.34493.0 (2026-08-20) changed gateway device-code sign-in to refresh silently. Previously the app prompted you to sign in again each time the access token expired.

The silent refresh has a condition: the gateway must also issue a refresh token. If your users are on v1.34493.0 or later and still see repeated prompts, check whether your gateway issues a refresh token along with the access token.